To see a discussion laid out visually and keep track of what everyone is thinking during a call, the Claude Code team has Claude draw it up as the conversation happens. What results frequently feeds a later working session and is thrown away after it has been processed. Kevin Martin's "How the Claude Code team uses Artifacts" identifies the tool as a whiteboard that Claude starts on request in Claude Meetings, a feature in beta.